**Turning thinking off on Claude Haiku 5.5: what it saves and what it costs**

On the Claude API, thinking is the reasoning a model writes before and between its answers and tool calls. Much of a model's capability comes from it, so switching it off suits only cases where speed matters more than accuracy.

Of Opus 5.5, Sonnet 5.5 and Haiku 5.5, Haiku 5.5 alone accepts the disabled setting, and only at `high` effort or below:

```
thinking: {"type": "disabled"}
```

The Claude Cookbook's latency optimization guide, published November 2, 2026, measured this setting on an agent that decides claims. In its results, p50 is the median task time and p90 is the time within which nine tasks in ten finished.

| Haiku 5.5 setting | Correct | p50 | p90 |
|---|---|---|---|
| `high`, thinking on | 97.5% | 4.9s | 15.7s |
| `high`, thinking off | 73.5% | 3.7s | 8.9s |
| `medium`, thinking off | 70.9% | 3.4s | 7.7s |
| `low`, thinking off | 72.0% | 3.3s | 7.6s |

At `high`, removing thinking took 1.2 seconds off the median and 6.8 seconds off p90, while accuracy dropped 24 points. Moving down to `medium` or `low` with thinking off gained a little more time and left accuracy around 71 to 72%.

The speed gain cost roughly one answer in four. For that reason the guide recommended keeping thinking disabled on Haiku 5.5 only when your own eval shows accuracy holding. The timings also depend on service conditions and may not replicate from run to run.